**Q: How do I go from unexpected data to a reframed paper using the Bio-Research plugin's "Answer Seeking Question" template?**

The framework, found in the plugin's Problem Inversion Strategies reference, runs through seven steps. Start with the original question you asked, then record the data you actually obtained. Step three explains the mismatch, or why those data don't answer the question. Step four sets out what the data do show clearly, meaning your solid findings. In step five you propose questions these findings could answer, with three slots provided. Step six assesses which of those questions is most interesting, and step seven settles how to reframe the paper or project around it.